The id of a file that code execution generated sits several levels inside a Claude API response. In the Java SDK, each item exposes it as `.fileId()`, and the items come from `.content()` on the result of `r.content().bashCodeExecutionResultBlock()`. The value `r` is the tool result reached through `block.bashCodeExecutionToolResult()` on a response content block. A second accessor, `block.codeExecutionToolResult()`, should be inspected as well. Reading generated files is non-beta and works with `client.messages()`.